Mechanics using a tablet troubleshooting aid ask a question, crawl under a tractor for twenty minutes, and return to a 404 error on their next message. The app has the Claude API remember the conversation and sends only new messages.

That mechanism is message threads (beta), which are best-effort and short-lived. An application should expect a thread to expire 5 minutes after the last response that the API stored. The API also deletes every thread no more than 1 hour after its last use. A twenty-minute gap is well past the expected expiry.

The recovery has three steps. The app catches the 404 and checks whether `error.details.error_code` is `thread_not_found`. If it is, the app sends the full conversation again from its own saved copy. It starts a new thread for the messages that follow.